**How to investigate a failing or costly workload with the Control Plane plugin**

Control Plane, a plugin on the Claude marketplace for running containerized apps, addresses two operating problems in its listing: workloads that fail and workloads that cost more than they need to.

**When a workload fails**

1. Ask Claude to diagnose the failure. The plugin draws on logs, events, metrics, and traces, and its tools include `diagnose_workload`.
2. Read the diagnosis before choosing what to do next.
3. Pick one of the follow-up actions that the listing names. The plugin can restart the workload, roll it back, or promote it.

**When the cloud bill is high**

1. Ask for a comparison of used CPU and memory against reserved CPU and memory.
2. Look for workloads whose reservations exceed their use. These are the over-provisioned workloads that, in the listing's words, are "inflating your cloud bill."

**Tools to recognize along the way**

Besides `diagnose_workload`, the plugin lists a set of tools for inspecting and exporting. Several begin with `get_`: `get_resource`, `get_pricing`, `get_command`, `get_image_build`, `get_app_files`, `get_repository_files`, `get_installed_template`, and `get_cpln_skill`. Two others in the same group are `browse_templates` and `export_terraform`.